Building a Linux bot that transcribes Zoom meetings involves three kinds of work, and the partner-built Zoom plugin for Claude assigns a skill to each. Generating the JWT token for SDK authentication falls to zoom-oauth. Fetching meeting details and OBF tokens (used for joining external meetings) falls to zoom-rest-api. The headless meeting bot itself belongs to meeting-sdk/linux, which the plugin's "Transcription Bot (Linux)" guide marks as the primary skill of the three.